Requesting a business briefing counts as implicit approval to pull the data behind it, so follow-up permission questions only delay the result. Suppose an owner says "catch me up on the business" and Claude answers, "Should I check QuickBooks for your cash balance? And is it okay to look at your HubSpot pipeline?" That exchange costs three more round trips before anything useful arrives, and such questions weaken trust in an assistant meant to work autonomously. Anthropic's business-pulse skill, in the small-business plugin, lists it as a Bad example and instructs Claude not to ask.